A "surprise me" slider sits at the top of a band-name brainstorming site. Dragging it adjusts three randomness values that travel with every Claude request. The site is about to adopt Claude Opus 5.6.

Those values are the sampling parameters `temperature`, `top_p` and `top_k`, and all three have to be omitted from Claude Opus 5.6 requests. The rule holds whichever model the code is migrating from, and a request that includes them can return a 400 error. A Python call without them looks like this:

```python
client.messages.create(
    model="claude-opus-5-6",
    max_tokens=4096,
    messages=[{"role": "user", "content": "Ten names for a surf-punk trio."}],
)
```

The developer should disconnect the slider from these fields. A framework or gateway that adapts requests by model ID deserves a look too: a release that doesn't recognize this ID might send settings that Claude Opus 5.6 rejects.